Trying different models and prompts for an agent, and serving each option to the right users, is done in LaunchDarkly through variations of the agent's config. Claude can create and update those configs, set up the variations, attach tools for function calling, and handle the targeting. It does so with the AgentControl skills that the LaunchDarkly plugin adds.